An authentication permission prompt has to be accepted only once, the first time the extension is used, and later sessions need no repeat of it. The other usage requirement is that the user has Lens Studio open. These two instructions make up the setup and usage guidance in the Claude marketplace listing for the Lens Studio extension, which helps build Lenses for Snapchat and Spectacles.